**Q: So I just rotated my Zoom token and exported the new value while Claude Code was open. Is there anything else I have to do for the Zoom Plugin to pick it up?**

One step remains: restart Claude Code or re-enable the plugin. Either action makes the Zoom Plugin's MCP servers restart with the new environment. The partner-built plugin, kept in Anthropic's `knowledge-work-plugins` repository, requires this after setting or rotating any of its three access tokens: `ZOOM_MCP_ACCESS_TOKEN`, `ZOOM_DOCS_MCP_ACCESS_TOKEN`, and `ZOOM_WHITEBOARD_MCP_ACCESS_TOKEN`. The rule therefore applies to a first-time setup as well as to a later rotation.